Approval status, the strict flag and the project's chosen extensions of the guidelines are settings that, in the SpecSheriff plugin, only an owner of the specification changes. SpecSheriff is listed in the Claude marketplace and includes a skill for viewing these owner-only settings and changing them. Among the plugin's seven skills, the one with this role is spec-settings.